**Questions and answers on choosing an inquiry type for `/legal-response`**

*What does the command accept?*
The legal-response skill in Anthropic's Legal Productivity Plugin takes an inquiry type as its argument. Five types have two spellings: `dsr` or `data-subject-request` for data subject access, deletion or correction requests; `hold` or `discovery-hold` for litigation hold notices; `vendor` or `vendor-question` for vendor legal questions; `nda` or `nda-request` for NDA requests from business teams; and `privacy` or `privacy-inquiry` for privacy-related questions. Three have one spelling: `subpoena` for subpoena or legal process responses, `insurance` for insurance claim notifications, and `custom` for a custom template.

*What if the type is left out or unclear?*
The workflow starts by identifying the type. With no type or an ambiguous one, Claude is told to show the available categories and ask which response the user needs.

*Why does the type matter?*
It determines which template is loaded, and several types have their own escalation triggers, the conditions that rule out a templated reply.

*When does `/legal-response hold` escalate?*
The hold list covers potential criminal liability, an unclear, disputed or potentially overbroad preservation scope, and questions about whether certain data is in scope. It also covers earlier holds for the same or a related matter, a hold that may significantly affect ongoing business operations, a conflict with regulatory deletion requirements, and a custodian (a person who must preserve data) objecting to the scope.

*When does `/legal-response nda` escalate?*
Four conditions are specific to NDA requests: a counterparty that is a competitor, government classified information, business context suggesting a potential M&A transaction, and unusual subject matter such as AI training data or biometric data.